A treasurer matching several payments in one sitting asks why she must approve each push to Xero separately. The tres-invoice-bill-matching skill in the TRES Finance plugin for Claude Code has Claude ask "Sync this transaction to {erpName} now? (y/n)" every time, and never sync without an explicit yes at that point, even if the original request included a sync. The skill gives the sync its own gate because the call is visible in the ERP and harder to undo than the match itself.

On a yes, Claude runs:

```graphql
mutation Sync($txIds: [String]!, $entityType: String!) {
  syncSpecificTransactions(transactionIds: $txIds, entitySourceType: $entityType) { status }
}
```

The `entitySourceType` argument mirrors the `entityType` used in the earlier `matchApAr` call, which is `"invoice"` or `"bill"`.